**What controls access to Managed Agents when I use Claude through Google Cloud?**

*I'm new to this. We're setting up Claude Managed Agents on the Anthropic-managed Google Cloud offering. Where do I decide who can get in?*

Google Cloud IAM is where you decide that. On Claude Models on Google Cloud (Anthropic managed), access to Claude Managed Agents, which is in beta on that platform, is controlled through Google Cloud IAM roles.

Two behaviors should shape your setup from the start. An IAM role reaches every workspace in the Google Cloud project, so the project is the unit you use to keep workloads apart. Also, taking away someone's Google Cloud access leaves running agent sessions and scheduled deployments going, so you have to stop those separately.